**`refresh.client_id` and `refresh.token_endpoint`**

`client_id` and `token_endpoint` are two required strings in the `auth.mcp_oauth.refresh` block of the `anthropic_beta_vault_credential` resource, part of the Anthropic Terraform provider. The first is the OAuth client ID used when refreshing the access token. The second is the token endpoint URL used for the refresh, and it is marked sensitive. Neither can be updated in place, so changing either one destroys and re-creates the resource.

```terraform
# Inside auth.mcp_oauth.refresh
client_id      = "example_client_id"
token_endpoint = "https://auth.example.com/token"
```